**Letting Claude make the payment call itself**

Sending money is the intended job of some Claude agents, and for them a blanket ban on paying would defeat the purpose. The recommended approach is to put a human approval on every single payment call and to delete the ban from the system prompt. The ban is two consecutive sentences, one beginning `Never initiate` and the next beginning `Prepare the payment request`. Both are found in the "Payments, account numbers, and financial records" block, the text Anthropic recommends for agents that handle payments.